Judge-human agreement is the number that shows whether an LLM judge (a model used to grade outputs) can be relied on in an eval for a Claude API application. It comes from running the judge on a few dozen cases that a human labelled independently, and it should be reported. If agreement on clear-cut cases falls well below about 90%, the judge prompt needs another iteration before its scores guide any changes. The figure is also what allows a cautious owner to trust a judge-graded taste metric.